**Q: My MCP server's 403 named only `orders:write`, yet Claude asked my authorization server for more scopes than that. Where did the others come from?**

They came from your discovery scope. On a step-up re-authorization, which is the flow triggered when your MCP server returns `403` with `error="insufficient_scope"`, Claude requests the union of two sets. The first set is whatever you name in the `scope` parameter of the `403` challenge, `orders:write` in your case. The second is the discovery scope: the `scope` parameter on your initial `401` `WWW-Authenticate` response. If your `401` doesn't send a `scope` parameter, Claude uses the `scopes_supported` value from your protected resource metadata in its place. Check those two places and you should find the extra scopes.